**Q: I'm new to raw video. Once the Zoom Meeting SDK for Windows gives me frames, how can I save them to disk and watch the result?**

The example in the Zoom plugin's zoom-meeting-sdk-windows skill appends each frame's three planes, Y then U then V, to a binary file named `output.yuv`. The file is opened with `std::ios::binary | std::ios::app`. In this code, `data` is the `YUVRawDataI420*` frame received in `onRawDataFrameReceived`, and `width` and `height` come from its `GetStreamWidth()` and `GetStreamHeight()`.

```cpp
size_t ySize = width * height;
size_t uvSize = ySize / 4;

std::ofstream outputFile("output.yuv", std::ios::binary | std::ios::app);
outputFile.write(data->GetYBuffer(), ySize);
outputFile.write(data->GetUBuffer(), uvSize);
outputFile.write(data->GetVBuffer(), uvSize);
outputFile.close();
```

For playback, the skill gives this command, which names the `yuv420p` pixel format and a 1280x720 video size:

```
ffplay -f rawvideo -pixel_format yuv420p -video_size 1280x720 output.yuv
```